**Check files** is the Inference hooks setting (Claude Enterprise only) that an organization must have on to receive file frames; file checks are in beta. When a member uploads a covered file, Anthropic sends the AI security server a request with `type` `"file"` and a `file` object, without `messages` or `model`. It arrives before the file is stored or reaches Claude, and one verdict decides that upload. Endpoint, headers and signature match the other frames. **Test connection** never sends a file frame.